**Q: I work in a university advising office and might point students to the career lesson in AI Fluency for Students. What should they be able to do when they finish it?**

Claude Academy sets four goals for "AI in career planning." Students should be able to use AI thoughtfully for exploring careers, building skills, searching for jobs and getting support with job applications. They should be able to produce authentic application materials with AI support without losing their own voice. They should be able to rehearse interview skills with AI acting as their coach. And they should be able to put together a strategic approach to career development that uses AI appropriately. The lesson's exercise can be done with Claude or with another AI of the student's choice.